Before spend on the Claude API is cut, an auditor searches the repository for something that judges whether LLM calls still produce good results. An eval qualifies, a test suite qualifies, and so do outcome checks on those calls. If the search finds nothing, a minimal eval can be built, which opens the way to changes in model, effort, budgets or multi-model architecture. Whichever check is found or built serves as the audit's quality bar.